**A script that quits with exit code 1**

Zainab added `--load` to an existing MCP Inspector CLI script for her Model Context Protocol (MCP) server. The command now exits `1`, and the envelope's `code` field reads `load_flag_conflict`. The old script still carried `--output-format`.

That code marks a flag combination that load testing does not allow. In the CLI, `--load` is rejected with any method other than `tools/call`. It is also rejected with any of these flags:

- `--app-info`
- `--output-format`
- `--list-stored-auth`
- `--print-handoff`

The same exit status and code apply to each pair of `--load-*` flags that cannot be combined. Zainab removes `--output-format` and confirms that the method is `tools/call`:

```bash
mcp-inspector --cli <server> --method tools/call --tool-name search \
  --tool-arg query=mcp --load
```